**Q: I'm new to Claude Code. I assumed plugins were just bundles of prompts, but adding a marketplace showed me a warning about running code. Is that real?**

Yes, take it literally. Claude Code plugins can run code on your computer, with access to your files and your shell, so they are more than prompt text. Claude Code 2.1.325 (November 13, 2026) updated its wording to say this outright in three places: the confirmations shown when you add a plugin marketplace (a place that plugins are installed from), the prompts that recommend a plugin, and the warning shown when you install one. Seeing the message when you add a marketplace is expected on that version, and it describes what plugins in general are able to do.